A wine-pairing assistant can locate winery pages online but never opens one to read the tasting notes in full. Its definition lists both web tools, the team has turned web tools on, and no error appears. The server is self-hosted Claude Managed Agents with `vertex` as the inference provider.

That provider explains the symptom: `vertex` supports `web_search` and not `web_fetch`. Both tools work with `anthropic`, with `foundry`, and with a `gateway` that uses the `anthropic-messages` format. On `bedrock`, or on a gateway in another format, neither works. Where a tool is unsupported, the agent simply runs without it; nothing is raised, and the definition continues to list the tool. The team can move to a provider that supports both tools, or remain on `vertex` and supply page reading through a custom tool or an MCP server.